Once a Salesforce admin has obtained access to the Salesforce in Claude plugin, someone has to decide how it is installed for groups in the Claude organization and configure the Salesforce MCP connector that links Claude to Salesforce. The person doing this work needs one of two roles in that Claude organization: Primary Owner or Owner. The plugin is in beta on all paid Claude plans for organizations that Salesforce has approved.